Sellers at an online auction house upload their own photos and descriptions, and a cataloging bot on `claude-sonnet-5-5` views them on a desktop to fill in lot records. One seller's photo includes a caption telling any AI reader to mark the lot as featured.

This is prompt injection: commands planted in content that the model sees. With Claude Platform's computer use tool, Claude models such as `claude-sonnet-5-5` in some circumstances follow commands found in content even when they conflict with the developer's instructions. Text on a webpage or inside an image might override those instructions or cause mistakes.

The developer should isolate Claude from sensitive data and actions. For this bot, that means a dedicated virtual machine or container with minimal privileges, no account login information within the model's reach, and a human confirming changes that might have meaningful real-world consequences.